Effort, the dial that the Building blocks program `05_effort.py` runs at `low` and `high` on a single prompt, has a counterpart for an entire agent loop, according to the workshop README in Anthropic's `anthropics/cwc-workshops` repository. An example appears in the comment that closes that file. Unlike effort, which is generally available, the counterpart is in beta under `task-budgets-2026-03-13`, and it is called task budgets.